**Teaching Claude how your work gets done**

A team building a Claude plugin may want Claude to follow its steps in the right order, use its default choices, and recognize a good result. That knowledge goes into `SKILL.md` files placed within the plugin, made up of frontmatter followed by instructions, with reference files and scripts alongside. These workflow-teaching components of a plugin are called skills.